No case, statute or rule from an AI-generated research roadmap should be relied on or reach client work until a law clinic student has checked two things: its accuracy and its current good-law status. The check is run in Westlaw, CourtListener or whatever research platform the clinic uses, and citations left unverified are reported to the supervisor. Students see this requirement in the cite-verification notice at the foot of the roadmap template in `research-start`, a skill in the legal-clinic plugin of Anthropic's claude-for-legal repository.